**Exercise: is the 1-hour cache worth it on Claude Fable 5.2?**

*Problem.* An analyst discusses a 50,000-token report with Claude Fable 5.2 through the Claude API and sends three messages 20 minutes apart. Base input costs $8 per million tokens. Ignoring output and the short new turns, compare the two TTL (cache lifetime) options of automatic prompt caching, which is enabled by one top-level `cache_control` field.

*Default 5-minute TTL.* Writes cost 1.25 times base, or $10 per million tokens. The entry expires between messages, so all three requests write: 3 × 0.05 × $10 = $1.50.

*1-hour TTL.* Writes cost 2 times base, or $16 per million tokens, so the single write is $0.80. Claude Fable 5.2 reads at 0.025 times base, or $0.20 per million tokens, so two reads add $0.02. The total is $0.82.

The longer lifetime costs less here. In the Python SDK, `cache_control` is a top-level argument, and the `ttl` key selects one hour. The strings `report_text` and `question` hold the analyst's content.

```python
client = anthropic.Anthropic()

response = client.messages.create(
    model="claude-fable-5-2",
    max_tokens=1024,
    cache_control={"type": "ephemeral", "ttl": "1h"},
    system=report_text,
    messages=[{"role": "user", "content": question}],
)
print(response.usage.model_dump_json())
```

On Amazon Bedrock (`bedrock-runtime`) the top-level field returns a 400 error, and explicit breakpoints on content blocks are required.

*Changing models.* Look up the read multiplier again, since no single figure covers every model. The 0.025x rate applies to Claude Fable 5.2, Mythos 5.2, Fable 5.1 and Mythos 5.1. Claude Opus 5.6, Opus 5.5, Sonnet 5.6 and Sonnet 5.5 use 0.05x. All other models use the standard 0.1x, so Claude Opus 4.8 reads at $0.50 against a $5 base.